**Q: Reviewing a C# MCP server. It sets `ValidIssuer` to our issuer. Does that guarantee only our issuer's tokens pass?**

Not by itself. With ASP.NET Core's JWT bearer authentication, `ValidIssuer` alone would also accept whichever issuer is named in the metadata downloaded from the authorization server. The MCP authorization guide's C# example on .NET 10 replaces it with a validator that sees both the token's issuer and the downloaded configuration:

```csharp
var issuer = "https://auth.example.com";

options.TokenValidationParameters = new TokenValidationParameters
{
    IssuerValidatorUsingConfiguration = (tokenIssuer, _, _, configuration) =>
        tokenIssuer == issuer && configuration?.Issuer == issuer
            ? tokenIssuer
            : throw new SecurityTokenInvalidIssuerException("Unexpected issuer"),
};
```

A token passes this check only when its issuer and the metadata's issuer both equal your configured value. Any mismatch throws `SecurityTokenInvalidIssuerException`.